# When your model ID is sent as entered

A model ID configured in Claude Desktop on third-party (3P) can reach Anthropic in the form you typed it if the app is older than 20.24353.0, or if the data is usage metrics for your organization's own reports. Where that ID is an Amazon Bedrock ARN, its AWS account ID is masked from Claude Desktop 18.19841.1 onward. Outside those cases, `acme/claude-opus-4-6` is reduced to the Claude model name `claude-opus-4-6`, or a placeholder word is used. This is how models appear in Claude Code's usage telemetry.